An operations manager at a logistics startup wants one list containing both the administrators and the people who handle billing in her Anthropic Console organization. She is unsure whether naming two roles will return people who hold either one.

It will. In the Anthropic Terraform provider (public beta), the `anthropic_organization_users` data source reads an organization's users and takes an optional `roles` argument, a List of String. It keeps the users whose `role` equals one of the supplied values, and the values are OR'ed together.

```hcl
data "anthropic_organization_users" "admins_and_billing" {
  roles = ["admin", "billing"]
}
```

A user whose role is `admin` matches, and so does a user whose role is `billing`. One case needs care: an empty list matches nothing. Writing `roles = []` does not switch the filter off, so to skip role filtering she should omit the argument.